High-throughput or cost-sensitive computer use workloads on Claude Opus 4.7 call for a different setting than the model's suggested default. According to Anthropic's internal benchmarking with the `computer_20251124` tool, which needs a beta header, such workloads should set `effort` to `low`. Where throughput and cost aren't the main concern, the suggested starting value of `effort` on Claude Opus 4.7 is `high`.